**How do I see or switch output styles in a headless Claude Code run? And is there a version requirement?**

Use the `/output-style` command in `-p` mode, the non-interactive way of running Claude Code. It has two forms. On its own, `/output-style` lists the output styles. Followed by a style name, as in `/output-style <style>`, it switches to that style.

```bash
claude -p "/output-style"
```

As for versions, this requires Claude Code v2.1.269 or later. If the command doesn't behave this way in your script or CI job, check which version is installed in that environment.